**I figured prompt caching shaves maybe 10 or 20 percent. Not worth a ticket this sprint, right?**

The measured effect was several times that. On August 19, 2026, Anthropic ran its 20-issue triage job on Claude Sonnet 5 with prompt caching off and again with it on, three runs each. Caching lets later requests read an already-stored prompt prefix at a lower price than fresh input. The average session cost $3.36 USD without caching and $0.57 USD with it, a saving of 83%.

Both sets of runs used `max_tokens` at 700 and set no thinking option, so thinking stayed at the model's default. The figure describes that multi-turn job on that model, and it comes from real runs in both configurations.